Amara, a QA analyst, is adding an automatic check to Claude Code and needs to know whether it will apply fixed rules or make a judgment call. A colleague told her that all such event-triggered checks are equally predictable.

That holds for when they fire, but not for how they decide. Claude Code hooks, which run on lifecycle events, come in several types: command, HTTP, `mcp_tool`, prompt and agent. All hooks are triggered deterministically. Only the first three, command, HTTP and `mcp_tool`, also execute deterministically. Prompt and agent hooks use Claude's judgment rather than a set of rules to determine their output. If Amara wants a check whose execution is deterministic, she picks a command, HTTP or `mcp_tool` hook; a prompt or agent hook still fires on its event but leaves the output to Claude's judgment.